**I have a workspace key for the Claude API. Surely that can pull usage reports from `/v1/organizations/usage_report/messages`?**

It can't. That endpoint is part of the legacy Usage and Cost API for Claude Console organizations, and keys scoped to a single workspace, workspace keys included, don't work with this API. A personal key or service account key does work when it is scoped to the organization. Such a key carries the permissions of the user or service account that it belongs to. Your other options are a Console Admin API key or an access token with the `org:admin` scope.